Once a customer's requests go out under your operator service account with `bill_to: "user_profile"`, the Claude API key that they gave you earlier is no longer what bills them, yet your copy of it still exists. Remove that stored copy and let the customer know it has been deleted. Doing both is the third and final step of migrating a customer to Linked billing (Claude Platform OAuth, beta), after linking them and switching how their requests are billed.